A performance engineer wants the simulated answers in her Claude apps gateway load test to match real traffic in length and pace, and she wants to keep her numbers between test runs. The `load_test_mode` block, available with Claude Code v2.1.282 or later on the gateway server, has three fields for this:

```yaml
load_test_mode:
  enabled: true
  reply_tokens: 750
  reply_seconds: 9.5
```

`enabled` is required, and the gateway refuses to start if the block lacks it. Setting it to `false` keeps the numbers in the file with the mode off. `reply_tokens` is roughly how many tokens of text each canned reply carries, a whole number from 1 to 100000 with a default of `750`. `reply_seconds` is how long a streamed reply takes, from 0 to 600 with a default of `9.5`, and `0` sends the whole reply at once. Non-streaming requests always get the reply at once. The mode must never run on a gateway that developers use.